Kwame manages cloud infrastructure for a research lab that reaches Claude through AWS. He wants to remove a storage entry from the organization, and a teammate told him to look for an ID beginning with `estrg_`. All he can find is the bucket's name and region.

Those may be what he needs. Through Claude Platform on AWS, an External Storage whose `provider_config.type` is `aws` has its bucket ARN as its ID, in place of an `estrg_` value. The format is:

```
arn:<partition>:s3:::<bucket_name>
```

Here `<partition>` is the partition of the bucket's region and `<bucket_name>` is the bucket's name. Kwame passes that ARN as the `external_storage_id` path parameter of the beta Delete External Storage endpoint, `DELETE /v1/organizations/external_storage/{external_storage_id}`. The ARN form applies only through Claude Platform on AWS and only to storage with the `aws` provider type.